The Claude apps gateway gained two upstream controls in Claude Code 2.1.295; an upstream is a provider behind the gateway, such as Amazon Bedrock. Every upstream can now carry an optional `models` list. Only the listed models are sent to that upstream, which holds on failover too, and one `*` in an entry is a wildcard. The release also added support for `timeouts.upstream_ttfb_ms` on Bedrock, Vertex, Foundry and other cloud upstreams. A value set there limits how long a stream may take to start, after which it fails over or gets a 502.